**Troubleshooting: a Claude Tag Attach Bundle request fails**

This entry covers the beta Claude API call that attaches a Claude Tag Bundle to a Slack channel or Slack workspace, `POST /v1/organizations/claude_tag/bundles/{bundle_id}/targets`.

**The response is HTTP 403.** The status alone is ambiguous, because four distinct errors of this endpoint share it. Read `error.details.error_code` in the response body, which for these errors holds one of:

- `api_key_scope_missing`
- `claude_tag_writes_not_enabled`
- `compliance_configuration_restricted`
- `organization_level_scoped_api_key_required`

Log that code along with the status. Like any method of the Claude API, this one can also return the general HTTP errors.

**The response is HTTP 400.** Check what kind of Slack conversation the request points at. Group direct messages cannot have a Bundle, and 400 is the answer when one is the target. Only a channel or a workspace can receive a Bundle.

**The target is a brand-new channel.** Verify that it has been set up. Attach Bundle works on channels and workspaces that are set up already; it never performs the setup of a channel as a side effect.

**The headers are in doubt.** Compare them with the known example set:

```
Content-Type: application/json
anthropic-version: 2026-10-21
anthropic-beta: experimental-claude-tag-2026-10-21
Authorization: Bearer $ANTHROPIC_API_KEY
```

Authentication in that set is the API key sent as a bearer token. The endpoint defines `anthropic-version` as an optional string and `anthropic-beta` as an optional array of beta names.